`IZoomVideoSDKDelegate`, the C++ event interface of the Zoom Video SDK for Windows, includes several small callback groups. Phone events use `onInviteByPhoneStatus` and `onCalloutJoinSuccess`. File transfer uses `onSendFileStatus` and `onReceiveFileStatus`, each with a `const FileTransferStatus& status`. Annotation uses `onAnnotationHelperCleanUp`, `onAnnotationPrivilegeChange` and `onAnnotationHelperActived`. Three more methods are `onMultiCameraStreamStatusChanged`, `onCallCRCDeviceStatusChanged` and `onVideoAlphaChannelStatusChanged`. This list follows the Windows API reference in the partner-built Zoom plugin of Anthropic's knowledge-work-plugins repository.

```cpp
virtual void onInviteByPhoneStatus(PhoneStatus status, PhoneFailedReason reason) = 0;
virtual void onCalloutJoinSuccess(IZoomVideoSDKUser* pUser, const zchar_t* phoneNumber) = 0;
virtual void onSendFileStatus(IZoomVideoSDKSendFile* file,
                             const FileTransferStatus& status) = 0;
virtual void onReceiveFileStatus(IZoomVideoSDKReceiveFile* file,
                                const FileTransferStatus& status) = 0;
virtual void onVideoAlphaChannelStatusChanged(bool isAlphaModeOn) = 0;
```